**Q: We reviewed a flagged case and found nothing wrong. What's the smallest curl command to say so?**

Call the Claude API's beta Respond to Review Case endpoint with only a `determination` in the body:

```bash
curl https://api.anthropic.com/v1/compliance/review/cases/$CASE_ID/respond \
    -H 'Content-Type: application/json' \
    -H 'anthropic-version: 2026-10-21' \
    -H "Authorization: Bearer $ANTHROPIC_API_KEY" \
    -d '{
          "determination": "no_violation"
        }'
```

Set `$CASE_ID` to the compliance review case's ID (`rvc_...`). An Admin API key with the `write:compliance_review_cases` scope can make this call. The `anthropic-version` and `anthropic-beta` headers are both optional for this endpoint. Send no `policy_categories` with `no_violation`, and remember that the call closes the case, which can't be reopened.